Three names, one kind of object: that was the puzzle at a podcast hosting company. An engineer's admin script failed once with a message about a "Bundle Domain" and later with one about a "network rule", and she went hunting for two resources that she had never created.

Both phrases come from the Claude Tag API (beta, Claude Enterprise organizations only, header `anthropic-beta: experimental-claude-tag-2026-10-21`), and both mean a domain entry, which allows or blocks hosts and belongs to a Bundle. Messages for domain errors say "Bundle Domain":

```text
the Bundle Domain is read-only
```

A `credential_host_restricted` message says "network rule":

```text
{allowed_hosts or auth.token_endpoint}: a network rule of the organization blocks requests to a host, or holds them for approval
```

To track down that second one, she lists her Bundles and reads each Bundle's domain entries, because the blocking entry can be in any Bundle.